**Q: My company uses the Anthropic Console but doesn't allow API keys. I was told that rules out signing in to Claude Code with a Console account. True?**

No longer. Claude Code 2.1.243 (August 25, 2026) added a keyless sign-in so that organizations that don't allow API keys can sign in. Start with:

```
/login
```

Choose Anthropic Console, then pick "Sign in with your Console account", which is the recommended option. This route is keyless, so you don't create an API key. The option to create an API key was not removed: it sits alongside the new choice for organizations that allow keys. If the keyless option is missing, check your version with `claude --version`.